A chat loop on the Claude API that needs prompt cache misses explained turn by turn has to tell the API which earlier request to compare with. It does so by keeping the most recent response `id` and sending it with the next request. At the start no response exists yet, so the loop sends `null`, written `None` in the Python SDK, and that still counts as opting in to cache diagnostics. The field that carries this value is `previous_message_id`, inside the `diagnostics` object.